**`skillCreationEnabled` in Claude Desktop on 3P**

`skillCreationEnabled` is a managed configuration key for Claude Desktop on third-party (3P), and its default is `true`. When an administrator sets it to `false`, users can no longer create skills or upload them in the app, and Claude stops offering to create or update skills. The key doesn't disable skills that already exist, which keep working after the change.